**How an allow swaps a prompt for a running tool (Managed Agents, Python)**

Once the first processed `allow` for a custom tool call reaches the Claude Managed Agents reference loop (beta, Python 3.11+, `anthropic` 2.19.0+), the open prompt ends and the tool starts. Later confirmations change nothing, because of this line:

```python
states.setdefault(event.tool_use_id, event.result)
```

The sender does not matter, so a script that can use an API key, a Claude API access token or a self-hosted worker's cloud credentials could approve its own call; keep those out of its reach. The swap works because asyncio tasks are keyed by step and call ID: `(confirm, id)` is cancelled and `(run, id)` is created.